**How to Run the "You at the Front" Exercise in Claude**

This exercise comes from the Claude Academy course AI Fluency for Scientists (beta). It illustrates "You at the front," the role in which you frame the question and decide what matters, while the AI searches the literature, plans and runs the analysis, interprets the results and drafts the write-up.

1. Step away from Claude for five minutes. With no AI, write rough notes on how your job might change over the next year if you used AI well.
2. Open your course chat, keep the notes hidden, and ask:

```
Based on what you know about my work, how might my job change over the next year, if I used AI well? Give me five ideas, one line each.
```

3. Read the reply. The course expects these five ideas to be sensible, and also close to what Claude would tell anyone in your field.
4. In the same chat, share your notes:

```
Before I asked you, I wrote down my own answer:

[how your job might change, in your own words]

Does this give you any ideas that you didn't have before? How would you build on my ideas to improve them?
```

The order is deliberate. When the thinking is the point, the course advises doing your own thinking first and involving the AI second, because you will notice things the AI can't and will be a better judge of its answer. Elsewhere the course makes a related observation: AIs tend toward generic answers unless they have context about your work. It teaches what an AI needs to know and how to make that context last between sessions.